**Two ways forward for a Claude Sonnet 5 application**

A team running cached conversations on Claude Sonnet 5 wants to alter its instructions between turns. It can rewrite the system prompt, which discards the system and message caches, or rewrite the tool definitions, which discards the whole prompt cache. Its alternative is to move to a different Claude model. The reason for the choice is a missing feature: mid-conversation system messages (`{"role": "system"}`), which Claude Sonnet 5 does not provide. The same two options apply to any other model without that support.